**Cleanup runbook: archiving subagent threads after a job in Claude Managed Agents**

Use this runbook when a multiagent session in Claude Managed Agents (beta, header `managed-agents-2026-04-01`) has produced its result and leftover subagent threads need tidying. In such a session a coordinator agent works on the primary thread, and each agent that it delegates to runs in a thread of its own. Archiving has one precondition: the thread must be idle.

1. **Set aside workflow threads.** If dynamic workflows are on, a thread that belongs to a workflow run cannot be archived while that run is open. None of the steps below lifts this restriction.
2. **Archive the idle threads.** No interrupt is needed for them.
3. **Include the parked threads in the same pass.** A thread in `requires_action`, waiting on a pending tool call, counts as idle for archiving, so it can be archived as it stands.
4. **Stop each running thread, then archive it.** Only a running thread has to be interrupted first. With the Python SDK, where `session` is the session and `thread_id` identifies the running thread:

```python
client.beta.sessions.events.send(
    session.id,
    events=[{"type": "user.interrupt", "session_thread_id": thread_id}],
)
```

Two mistakes are worth guarding against in step 4. The first is dropping `session_thread_id`. That field limits the interrupt to one thread, and without it the event reaches every non-archived thread in the session, the primary thread included. With dynamic workflows on, separate rules decide what such an interrupt does to open runs and their threads. The second mistake is working from a stale list of threads: a `user.interrupt` that names a thread which has already terminated is rejected with a 400 error, so a loop that interrupts every thread it has ever seen can fail partway through.